**plan-payroll: tools that are not listed**

The plan-payroll skill in Anthropic's Small Business plugin calls its named connectors "the tested paths, not a wall." If an owner wants to use a tool that is unconnected or not on the list, Claude is instructed to offer `build-connector`. That skill looks in the connector directory first and connects through Zapier otherwise; it never hand-builds against a raw API. After the connection exists, the new tool works in plan-payroll as an ordinary optional connector and is subject to the same approval gates.